Workload Identity Federation (WIF) builds Claude API authentication on an identity provider (IdP) that your organization already operates. The provider can be AWS IAM, Google Cloud, or any standards-compliant OpenID Connect (OIDC) issuer. Workloads prove who they are with short-lived OIDC tokens from that provider, so no static secret has to be minted, stored in CI, or rotated, and none can leak. WIF is not a complete security solution by itself: federated authentication is only as strong as the IdP that signs the tokens, so pair it with the controls the IdP already supports.